**Reviewing an MCP Server Card import before adding the server**

An id like `weather-2` appears during a Server Card import in the MCP Inspector web client (since 2.21.0) when another server already has the id derived from the card's name; this default fills **Server name**. A warning that the card came over plain HTTP, the result of the schema check, and the URL that responded are all reported under **Validation**. To see the exact URL and headers the Inspector will store and send, secrets masked, open **What will be saved**.